Wei's setup endpoint for a design-asset connector stores whatever URL an administrator's request contains. A tester submits one that a different customer already trusts, and it is saved. In express admin setup for Enterprise Managed Auth (Claude Team and Enterprise plans), Claude sends the issuer of identity assertions in this body:

```json
{"ema_issuer": "https://identity.anthropic.com/issuers/<issuer-id>"}
```

Wei's server must refuse two kinds of issuer. One is an issuer already registered to another customer's workspace, meaning their tenant in his product. The other is an issuer that is neither a Claude issuer URL nor the workspace's own single sign-on issuer. To refuse, the server changes nothing and returns a `4xx` status with `error` and `error_description`, which Claude shows to the administrator. The error code for another customer's issuer is `issuer_in_use`.